A task-augmented request, in the design of Model Context Protocol (MCP) proposal SEP-1686 (created 2025-10-20), is a request such as a tool call that also carries task metadata so that its result can be fetched later. The server processes it according to its own capabilities. When the server has no task support for that request type, it ignores the task metadata and returns the result normally through the original request/response flow. SEP-1686 is a historical record, and later protocol changes are not reflected in it.